A postdoc in neuroscience opens a chat knowing only that his research feels off track. He cannot yet say what sort of help he wants.

The scientific-problem-selection skill, in the bio-research plugin of Anthropic's anthropics/knowledge-work-plugins repository, tells Claude to start by presenting three entry points. The first is to pitch an idea for a new project, to work it up together. The second is to share a problem in a current project, to troubleshoot together. The third is to ask a strategic question, to navigate the decision tree together.

The skill gives its reason for this opening: "This conversational entry meets scientists where they are and establishes a collaborative tone." If the postdoc's trouble is a failing experiment, he picks the second option. If he doubts the direction of his work as a whole, the third fits better.